The create request, which carries `"thread": {"type": "create"}`, is the only place where a Claude Messages API message thread (beta, header `message-threads-2026-08-12`) receives `system` and `tools`, along with any `cache_control` set on them. A thread keeps the conversation on the server briefly, and later continue requests send only new messages. Different values call for a new thread: another create request holding the full conversation plus the new `system` or `tools`. On several models, Claude Opus 5.6 among them, that request can return a 400 unless existing `thinking` and `redacted_thinking` blocks are left out.